**The Add menu on a Claude Tag scope's page**

In Claude Tag, the **Add** menu under **Claude's access** gives one scope a single item with no bundle involved. A scope is the **Slack** page (every connected workspace and channel), one workspace, or one channel. An admin reaches the menu by opening the scope's page from the **Channels** tab under **Claude's access** at `claude.ai/admin-settings/claude-tag`. Choosing **Connector**, **Repository**, **Plugin**, or **Skill** opens a dialog on the tab for that kind. Inside the dialog, the **Connectors**, **Plugins**, **Skills**, and **Repositories** tabs switch from one kind to another.